**Q: Claude apps gateway ignores my `ANTHROPIC_*_BASE_URL` env vars for Bedrock. Fix?**

Set `base_url` on the upstream. In Claude Code 2.1.321 (November 9, 2026), the Claude apps gateway's Bedrock, Vertex and Foundry upstreams were changed to ignore the `ANTHROPIC_*_BASE_URL` variables in the gateway's environment. Those variables no longer redirect any of the three upstream types. To use another endpoint, move the address out of the environment and into the `base_url` field of the upstream it applies to, and do the same for Vertex or Foundry upstreams if you run them.